**Q: During setup, privacy-legal asked for the folder with our finished reviews and also for the location of the policy document. Am I right that both are for spotting when the policy has fallen behind what we actually do?**

Yes, each with its own role. In Anthropic's privacy-legal plugin (claude-for-legal repository), the `/policy-monitor` skill crawls the folder or shared drive where you save completed privacy impact assessments (PIAs), data processing agreement (DPA) reviews and triage results. It does this to detect drift, meaning that your team's practice has moved ahead of its written policy.

The location of the actual privacy policy document, the one published or shared with customers, serves the next step: Claude needs to read it to suggest edits when drift is found.